Connecting to an MCP server and converting its tools for Claude are jobs for two different Go packages, and both import paths end in `mcp`. For use with the beta tool runner in the Claude API's Go SDK, the conversion package is downloaded beforehand:

```
go get github.com/anthropics/anthropic-sdk-go/v2/mcp
```

The program imports `github.com/anthropics/anthropic-sdk-go/v2/mcp` under its own name, and imports `github.com/modelcontextprotocol/go-sdk/mcp`, the connecting package, under the alias `mcpsdk`.